Matching on the Go type of an error reveals that the Claude API sent a non-2xx response, but not which one. A missing model (404) and a rate limit (429) look identical at the type level in the Go SDK, so a chain of status-specific classes cannot be built. Telling them apart means comparing a number, as in `apierr.StatusCode == 429`, where `apierr` is the single shared type `*anthropic.Error` obtained with `errors.As`.